**Q: How many worker processes can I point at the Claude API? I need my org's actual per-minute allowance to do the math.**

Get the numbers from the Rate limits page in the Claude Console:

`https://platform.claude.com/spending/rate-limits`

That's where an organization views its Claude API rate limits, which are the maximum requests per minute (RPM) and tokens per minute (TPM). Use your own organization's values for the calculation, since limits depend on the usage tier it has been placed on, and check the workers' combined traffic against both the request figure and the token figure. The monthly cost ceiling is a different limit with its own Console page, Spend limits, so don't look for it among the per-minute numbers.